Claude in Chrome operates Google Drive through the browser, using the same interface that a person uses. Inside that interface it can see the files, create folders and move files from one place to another. Nothing has to be downloaded to the computer or uploaded back to Drive for the extension to reorganize the files.